`web_tools` is the group of server settings that an agent's web tools must agree with in self-hosted Claude Managed Agents. While the agent and those settings conflict, two operations fail with a `400` error: saving the agent and starting a session with it. You can resolve the conflict from either side, by editing the agent or by editing the server's settings. Read the last part of the error message first, because that is where the server names the specific cause.